"Where in the stack you count changes the number" is a measurement trap described in the `incident-investigate` checklist of Anthropic's claude-tag-oncall plugin. A retrying client turns one failed user action into several failed calls further in, so inner-layer error counts overstate impact, which the outermost layer should measure, while accurately describing load on the dependency. The reverse distortion appears once a limiter, shedder or breaker trips: traffic observed behind it is only what was admitted. The rejected/dropped counter or client-side attempts reveal what was actually asked for.